**Worked example: a first local session in Manual mode**

Priya has the Claude desktop app open on the **Code** tab, where Claude Code lives, and she wants to try it on a short utility script she wrote herself. A small, familiar project like this is the quickest way to see what Claude Code can do.

She starts with the row of controls under the prompt box. The first control is the environment selector. She clicks it and picks the top entry in the **Local** group. Next to it sits the project folder control, where she selects **Open folder…** and chooses the script's directory. (Had the environment been displayed above the prompt box in a new session, that would have meant her app had the earlier layout.)

Toward the right end of the same row is the model picker. She selects a model without deliberating long, because the same picker lets her switch later.

Her task goes into the prompt box as plain text:

```text
Find a TODO comment and fix it
```

This begins a session, which is a conversation with Claude about her code.

The row under the prompt box also shows the permission mode, the setting that determines whether Claude waits for approval. Hers reads **Manual**, so Claude does not apply its edit straight away. It proposes the change and pauses. Priya sees real-time updates as Claude works through the request, a diff showing exactly what will change, and buttons for approving or declining. She reads the diff and approves, and only then is the change applied. Each further change that Claude proposes in Manual mode gets its own approve-or-decline decision.